An agent that runs without thinking, compels Claude to call a tool, and controls a computer needs three edits to work on Claude Opus 5.6. This applies to Messages API code coming from Claude Sonnet 5 or from Claude Opus 5, 4.8, 4.7, 4.6, 4.5, or 4.1. Computer use moves to the toolset, with an updated agent loop. The forced tool choice becomes `auto`. The thinking type to delete is `disabled`.